One approval does not cover an organization's whole lineup of cyber products on Claude: each service or product it offers must be approved separately under Anthropic's Cyber Verification Program (CVP). An organization with two such offerings therefore needs two approvals. Before applying for a constrained product, a defensive security tool whose customers can't direct the model or view its raw output, the organization first needs approval for a CVP tier. After that, the application goes through the Verification Portal.